New to his team at a media agency, Kwame notices small numbers sitting beside each secret in an OAuth credential's Terraform configuration. He worries that they must match some counter on Anthropic's side and hesitates to touch them.

They don't have to match anything. In the `auth.mcp_oauth` block of the Anthropic Terraform provider's `anthropic_beta_vault_credential` resource, there are three version companions: `access_token_wo_version`, `refresh_token_wo_version` and `client_secret_wo_version`. Each can be any number, and none of them is ever sent to the API. They exist because Terraform never stores write-only values and cannot tell when one changes. Changing a companion sends the matching write-only value (`access_token_wo`, `refresh_token_wo` or `client_secret_wo`) to the API in place. To rotate the client secret, Kwame edits it and moves its version from `7` to `8`.

```terraform
client_secret_basic = {
  client_secret_wo         = "rotated_example_secret"
  client_secret_wo_version = 8
}
```